A sheet-music marketplace already has a dependable agent that checks one score's metadata, with its own model, prompt and tools. A thousand uploads are waiting, and the developer wants that same checker used on them, not an improvised one.

Dynamic workflows in Claude Managed Agents (beta) let a session's agent run such a job across many threads, which are context-isolated event streams inside one session. Listing the checker in `workflows.predefined_agents`, within the main agent's `multiagent_20261001` block, makes it available to a run's threads. It runs with its own configuration, as a roster agent does when a coordinator delegates to it.

One restriction applies: the checker must not have `multiagent` set itself. An agent with that block, of either type, can't be listed in another agent's `workflows.predefined_agents` or placed in another agent's roster.